The `CacheControl` value on a Claude API request does more than mark content for prompt caching: in the Claude Go SDK it also sets the TTL (time to live) of the cache. Two forms are available, a helper for the default and a struct literal for the longer duration.

```go
anthropic.NewCacheControlEphemeralParam()                                          // default, 5 minutes
anthropic.CacheControlEphemeralParam{TTL: anthropic.CacheControlEphemeralTTLTTL1h} // 1 hour
```

Either expression can be assigned to `CacheControl`, for example on the last block of `System`.